**How to build a production release gate with a Claude Code hook**

These steps follow the "Hooks as approval gates" play in Anthropic's AI-native SDLC playbook (August 21, 2026). A hook is a script that runs before Claude acts.

1. Have engineering leadership, change management and compliance list the human approval gates that must survive, such as change management sign-off, release authorization and edits to protected paths.
2. Have the platform engineer turn each gate into a hook. The playbook's example registers one in `.claude/settings.json`:

```json
{
    "hooks": {
      "PreToolUse": [
        {
          "matcher": "Bash",
          "hooks": [
            { "type": "command",
              "command": "\"${CLAUDE_PROJECT_DIR}\"/.claude/hooks/production-gate.sh" }
          ]
        }
      ]
    }
}
```

3. Write the gate at `.claude/hooks/production-gate.sh`:

```bash
#!/bin/bash
# Production deploys require a named release authorization
shopt -s nocasematch
if ! cmd=$(jq -er '.tool_input.command'); then
   echo "The release gate couldn't read the command. Is jq installed?" >&2
   exit 2
fi
if [[ "$cmd" == *"deploy"* && "$cmd" == *"production"* ]]; then
   if [ -z "$RELEASE_APPROVAL" ]; then
     echo "Production deploys need a release authorization." >&2
     exit 2 # exit 2 blocks the action; the message goes to Claude
   fi
fi
exit 0
```

4. Run `chmod +x .claude/hooks/production-gate.sh` to make it executable.

Exit code 2 stops the action, and the message written to stderr is passed to Claude. The playbook asks that every block explain itself, so that the reason and the route to approval show up in Claude's output.

Two limits apply. The matcher is `Bash`, so deploy tools that Claude calls over MCP are not inspected and need a separate gate. A hook kept in project settings also doesn't run if Claude starts in a subfolder. The playbook keeps team hooks in `.claude/settings.json` in git, and puts non-negotiable ones, including any gate that must always hold, in managed settings owned by the platform or IT admin, where individual engineers cannot switch them off.